MCP servers can reach a TypeScript Agent SDK session from several directions: claude.ai connectors, plugins, user settings, a project `.mcp.json` file, and the `mcpServers` option in your code. When you want the session to run with the servers you pass in `mcpServers` and disregard the other four, turn on `strictMcpConfig`. The flag is off (`false`) until you set it to `true`.

```typescript
const options = {
  strictMcpConfig: true,
  mcpServers: myServers, // Record<string, McpServerConfig>
};
```